**How `query()` validates the `skills` list in the Claude Agent SDK**

`query()` in the Claude Agent SDK checks the names in the `skills` option, the list that controls which Agent Skills Claude can invoke. If any entry can't work as an exact skill name, `query()` rejects the list, and it does so before starting the Claude Code process. Older releases lacked the check: TypeScript Agent SDK versions before 0.3.221 and Python Agent SDK versions before 0.2.129 didn't run it.

```typescript
// TypeScript 0.3.221 and later: query() rejects this list
const options = {
  skills: ["docs:*"]
};
```